# Key Terms: Storage and Keys for Companies Offering EFS

These terms appear when a company connects storage in order to offer Enterprise Frontier Safeguards (EFS) to its customers on Claude Platform.

**Path.** The decision about who holds the encryption key and the bucket. It is made ahead of setup, since connecting the bucket and creating the EFS workspace both turn on it. A company whose customers all hold their own key and bucket performs neither step.

**Transcripts.** Readable copies of prompts and responses. The bucket that the company connects has to be able to receive them.

**Safety Cases.** The second thing the bucket must accept. A company that lacks a bucket able to receive Transcripts and Safety Cases gets no Safety Cases for requests that carry a user profile ID.

**Storage destinations.** The part of the Claude Console's Data retention page (platform.claude.com/data-controls/retention) where the bucket is connected. Select **Organization** at the top of the page, then follow **Connect storage** together with your cloud team. A company that uses its own customer-managed key also creates and registers the key at this stage.

**Customer-managed key.** An optional encryption key, either the company's or a customer's. Access to this feature can lag EFS access by a day.

**Encryption keys.** The item that shows key access has arrived. It appears on the same Data retention page with **Organization** selected. Anyone planning to use a key waits for it before registering the key or creating the workspace. If a day passes and it is still absent, the account team or support is the next contact.